# Briefing: how the `anthropic` Ruby gem is layered

**Runtime tier.** Code under `lib/anthropic/internal/**` knows nothing about particular providers and needs no dependencies. The gem includes its own Net::HTTP transport, multipart writer and SSE (server-sent events) decoder, which lets it stream in both directions without forcing an HTTP stack onto applications. Decoding that belongs to one provider sits elsewhere: Bedrock's binary event-stream is handled in `helpers/bedrock/` and applied through that client's `provider_middleware`.

**Dependencies.** The gemspec lists four range-pinned runtime gems, and `dependency-versions.yml` exercises them across versions. The optional integrations, `aws-sdk-bedrockruntime`/`aws-sdk-core`, `googleauth` and `mcp`, are required lazily by whichever helper uses them, with an error that names the gem to add.

**Helpers.** Hand-written features belong to `Anthropic::Helpers::*`. Users reach them through alias shims at the top of `lib/anthropic/`, so `bedrock.rb` provides `Anthropic::BedrockClient` and `streaming.rb` provides `Anthropic::Streaming`. Each new public helper gets a shim, rbi/rbs signatures and a mention in `helpers.md`.

**Duplication.** Much logic appears more than once. GA and beta versions sit side by side in `resources/messages.rb` and `resources/beta/messages.rb`, and some entry points come in fours: `create`, `stream`, `stream_raw` and `count_tokens`. Every platform client derives its own base URL and attaches per-attempt auth, while Bedrock and Vertex also rewrite the request in `adapt_request`. The repository's CLAUDE.md prefers shared pieces such as `Helpers::Messages` and `AWSAuth` to parallel copies.

**Consistency with sibling SDKs.** CLAUDE.md treats matching the other SDKs as the default for environment variable and option names, header semantics, credential precedence, the non-streaming `max_tokens`/timeout guard, telemetry values and helper shapes. A deliberate divergence should be mentioned in the pull request.